`client.files.delete(file_id)` removes a file from the Claude Files API. Its argument is the file's ID string, the same value that an upload returns as `id`. Deletion is free, like uploading and listing. The method belongs to the Anthropic Python SDK's `client.files`, used on version 0.124.0 or later with no beta header. The Files API is not available on Amazon Bedrock or Google Vertex AI.

```python
import anthropic

client = anthropic.Anthropic()

client.files.delete("file_011CNha8iCJcU1wXNR6q4V8w")
```